**How to get JSON from Claude Opus 5.6 in Python when your code was written for Claude Opus 4.1 or 4.5**

Find out how your code obtains JSON today, then follow the matching path.

**Path A: you prefill.** If the request ends with an assistant turn that you began, for example with `{`, Claude Opus 5.6 returns a 400 error. Delete that turn. Use structured outputs, which make the response follow a schema, or describe the format in the system prompt.

**Path B: you pass a Pydantic model.** A model class given as `output_format` to `parse()` or `stream()` keeps working as is, with no beta header, because the Python SDK sends it as `output_config`.

```python
result = client.messages.parse(
    model="claude-opus-5-6",
    max_tokens=4096,
    output_format=Ticket,  # Pydantic model
    messages=messages,
)
```

**Path C: you pass a schema dictionary.** Python SDK v1.0 and later raise a `TypeError` when `output_format` receives one. Move the value to `output_config.format`.

**Path D: you build the request body yourself.** The deprecated `output_format` field returns a 400 error unless the `structured-outputs-2025-11-13` beta header is present. Its value belongs in `output_config.format`. Colleagues using other SDKs will see `output_config.format_` in Ruby, `outputConfig.format` in Java and PHP, and `OutputConfig.Format` in C# and Go.

Once structured outputs are in place, make three changes around the call:

1. Catch parse errors from `client.messages.parse()`, which can raise a JSON error. The TypeScript method can too.
2. If you read content blocks directly, take the JSON from the final `text` block, because Claude Opus 5.6 can leave unfinished JSON in an earlier one.
3. Retry on 429 and 529, which the API can return when it compiles a JSON output schema.